Adverse events already known to occur with a study intervention are called expected adverse reactions, and a trial should gather them in a standard, systematic format, graded on a scale that rests on functional assessment or on the magnitude of the reaction. That instruction appears under heading 8.3.3.3 (Expectedness) of FDA-Clinical-Protocol-Template.md, the Phase 2 and 3 IND/IDE protocol template bundled with the clinical-trial-protocol skill in Anthropic's anthropics/healthcare repository on GitHub.